**Worked example: a release lead and its $25 session (Claude Managed Agents, beta, Python SDK)**

A team has two stored agents, `reviewer` and `test_writer`, and an environment `env`. They want a third agent on `claude-opus-5-6` to act as coordinator, the agent that hands work to the others inside one session.

```python
orchestrator = client.beta.agents.create(
    name="Release lead",
    model="claude-opus-5-6",
    system="Send diffs to the reviewer and missing coverage to the test agent. When a release touches many files, start a workflow run that reviews them in parallel.",
    tools=[{"type": "agent_toolset_20260401",
            "default_config": {"permission_policy": {"type": "auto"}},
            "configs": [{"name": n, "enabled": False} for n in ("web_fetch", "web_search")]}],
    multiagent={
        "type": "multiagent_20261001",
        "subagents": {
            "type": "enabled",
            "predefined_agents": [
                reviewer.id,
                {"type": "agent", "id": test_writer.id, "version": 4},
                {"type": "self"},
            ],
            "inline_agents": {"type": "disabled"},
        },
        "workflows": {"type": "enabled", "predefined_agents": [reviewer.id],
                      "inline_agents": {"type": "disabled"}},
    },
)

session = client.beta.sessions.create(
    agent=orchestrator.id, environment_id=env.id, async_tools={"type": "enabled"},
    budget={"type": "limit", "max_list_cost": {"amount": "2500", "currency": "USD"}},
)
```

`multiagent` is an argument beside `tools`, never an item inside it. The roster, the list of agents available for delegation, goes in `subagents.predefined_agents`, which takes as many as 20 entries.

The second call mentions neither `reviewer` nor `test_writer`. The platform reads the roster from the coordinator's stored configuration, so the coordinator's ID is the only agent the session names.

Dynamic workflows, which suit jobs with many pieces, would be active even without the `workflows` key, because only `{"type": "disabled"}` turns them off. The team writes `{"type": "enabled"}` anyway and pairs it with the last sentence of the `system` prompt, which says when a run should start. That pairing is the recommended setup, except when workflows are unwanted or the agent's cost must stay low.

Having workflows on is the reason for the `budget` argument. Its amount counts cents, so `"2500"` means $25.

The SDK adds the `managed-agents-2026-04-01` beta header itself. Amazon Bedrock accepts only the older `coordinator` type for `multiagent`, so this block does not apply there.